Who absorbs the prompt-cache expense when a request has to move to a second model because the first one declined it? For a request that Claude Fable 5.2 refused (HTTP 200 with `stop_reason: "refusal"`) and that is then retried on another model, the prompt-cache cost of switching models is refunded. The name of this refund is fallback credit.